An aquarium-supply retailer is moving its fish-care assistant between vendors' clouds and wants to keep one behavior: when Claude declines a water-treatment question, a second model gets a try without extra code. Will that survive the move?

That behavior is server-side fallback, and it is in beta on two platforms: the Claude API and Claude Models on Google Cloud (Anthropic managed). The retailer should also check its model ID against the supported set:

- Opus: `claude-opus-5`, `claude-opus-5-5`, `claude-opus-5-6`
- Sonnet: `claude-sonnet-5-5`, `claude-sonnet-5-6`
- Fable: `claude-fable-5`, `claude-fable-5-1`, `claude-fable-5-2`
- Mythos: `claude-mythos-5-1`, `claude-mythos-5-2`

With one of those ten models on either platform, the assistant sends the beta header `server-side-fallback-2026-07-01` together with the `fallbacks` field, and a safety classifier's refusal can then be retried on another model.